**Timeline: one way work can unfold with the `ai-governance-legal` plugin**

This timeline follows a team using the AI Governance Plugin (`ai-governance-legal`) from Anthropic's claude-for-legal GitHub repository, from preparation to recurring checks.

**Before setup.** Users are advised to have four kinds of material ready for `/ai-governance-legal:cold-start-interview`, provided they exist: an AI or acceptable use policy, one earlier impact assessment, the key vendor AI agreements, and a model inventory or approved tool list.

**When recording AI systems.** The team manages a per-system inventory for the EU AI Act with this command:

```
/ai-governance-legal:ai-inventory [list | add | edit | classify | show]
```

Every entry tracks a risk tier and a role. The six roles are provider, deployer, importer, distributor, authorized rep and product manufacturer.

**When a use case needs an assessment.** Running `/ai-governance-legal:aia-generation [use case]` produces an AI impact assessment (AIA) in the team's house style. Intake questions come first, followed by the assessment in house format. A policy consistency check comes third, and mitigation conditions come last.

**Every week.** The `/ai-governance-legal:policy-monitor` command sweeps for AI policy drift. Its skill crawls outputs looking for places where practice has drifted and drafts updates to AI policy language. For the sweep to work, an outputs folder must have been configured during setup.

**When someone proposes a new practice.** The same `/ai-governance-legal:policy-monitor` command answers a direct query about the proposal, and this mode works without the outputs folder.